Line breaks and tabs are safe in a Claude Tag Bundle's instructions, whether the breaks are line feeds or carriage returns. A control character, a directional formatting character, or a run of invisible characters is not safe, and the response is `400`. The rule responsible is the hidden-character check of Update Bundle, in the beta Claude Tag API for Claude Enterprise organizations only. Resending text that matches the stored `instructions` exactly bypasses that check.